While testing the plugin before a rollout, an operations lead notices that some portfolio reviews never ask permission to save anything, and she suspects a missing prompt. The behavior is intended by the portfolio-rebalance-review skill in Anthropic's Claude for Financial Advisors plugin. The permission question exists only because the analytics platform, such as BlackRock Advisor Center, reads a saved portfolio that the plugin cannot delete later. The rule is that a run that saves nothing asks nothing. Four kinds of run qualify: one that analyses a portfolio already saved, one where the analytics platform isn't connected, one with no holdings to build from, and one whose security search (the lookup that resolves positions on the platform) failed. In each of these the skill tells Claude not to raise the save request.